A service that registers each new end customer with a user profile, a record used to attribute requests to that customer, needs three things in order to do so in a Claude Platform on AWS organization. It has to point at the base URL of Claude Platform on AWS. It has to authenticate the way that platform does. And the principal it runs as has to be granted the user profile IAM actions.